**A teammate put "baseline latency" in our Claude model comparison sheet. What belongs in that column?**

*New to this, and I don't want to fill it with the wrong number.*

That column holds the time a model takes to process the prompt and generate its response, with input and output tokens per second left out of consideration. Read it as a rough indicator: it gives you a general idea of how fast the model is. Keep it separate from time to first token (TTFT), a different measurement that runs from sending the prompt until the first token of the response is generated. TTFT matters most when you stream output from the Claude API, while baseline latency describes the model's speed in general.